A department head in a university faculty, Martin Okafor, is asked by a senior lecturer whether an academic with no engineering team could realistically put working tools into use. Martin wants one concrete example with numbers.

One appears in the description of the Code with Claude session "What happens when domain experts can finally build". According to that description, a cognitive science professor used Claude Code to ship three production tools in six months. The professor had 20 years of research behind them, in expertise, decision-making and learning. Martin can pass on three figures: 20 years of research, three production tools, six months. He should attribute them to the session description, since that is where the claim is made, and name Claude Code as the tool the professor used.